**Response cards for debate preparation with Claude**

Response cards are concise, prepared answers to predictable debate questions. Claude can predict the 5-10 topics or questions a person is most likely to face, based on their position, and help draft an answer for each. A sample request asks for the 5 most likely questions, each with a 30-second response that directly answers the question, uses evidence and doesn't sound rehearsed.